**Q: When is `/eval-builder` worth running?**

Three situations suit Claude Code's `/eval-builder` command, which tests `/code-review` against old pull requests from your Git history:

* You want to evaluate `/code-review` on your own code, to see which past bugs it catches and where its gaps are.
* A bug got through review. `/eval-builder` helps you find out why `/code-review` missed it, and you can close the gap with a rule in `REVIEW.md`.
* You're editing the `REVIEW.md` at your repository root and want to confirm that the change helps before you merge it.

The command is in public beta, and it requires a Claude subscription and Claude Code v2.1.346 or later.